**Undoing an invoice or bill match in TRES**

A user who has linked a blockchain sub-transaction to an ERP invoice or bill may later want that link reversed. The TRES Finance plugin's `tres-invoice-bill-matching` skill, which creates such links with the `matchApAr` mutation, also lists an operation for reversing them, to be used when the user asks for it. Undoing a match is a mutation rather than a query, and its name in TRES is `manualUnmatchSubtransactions`.